A plant nursery's website needs care tips for every species it sells. The developer works in Python and has been running a thread pool of single calls, though the tips can arrive hours later.

One call to the Message Batches API replaces the pool and costs 50 percent of standard prices. In the Python SDK, `client.messages.batches.create` takes a `requests` list. Each `Request` pairs a unique `custom_id` with `MessageCreateParamsNonStreaming`, which holds the usual Messages parameters. The two types are imported from different modules:

```python
import anthropic
from anthropic.types.message_create_params import MessageCreateParamsNonStreaming
from anthropic.types.messages.batch_create_params import Request

client = anthropic.Anthropic()

message_batch = client.messages.batches.create(
    requests=[
        Request(
            custom_id=plant,
            params=MessageCreateParamsNonStreaming(
                model="claude-opus-5-6",
                max_tokens=1024,
                messages=[{"role": "user", "content": f"Care tips for {plant}"}],
            ),
        )
        for plant in ["lavender", "fern"]
    ]
)
print(message_batch)
```

The requests are then processed asynchronously and independently.